**Q: I always treated a tool's description as a comment for other developers. Does it matter what I write there when the client is Claude?**

It matters, because Claude is the reader. An MCP tool is a function that a server offers to Claude, and Claude reads the tool's `description` to decide when to call it.

In Claude's MCP server quickstart, written in JavaScript with the MCP TypeScript SDK, the `roll_dice` tool is registered through `server.registerTool` with this field:

```js
description: 'Roll `count` dice with `sides` sides each. Returns each roll and the total.',
```

That text says what the tool does, names its two inputs, and states what comes back. Your server supplies the function and its wording, and the decision to call it is Claude's.